**My Claude Agent SDK agent gets permission errors when it tries to edit files**

It starts fine, then fails on file operations with permission errors. I was about to start changing folder permissions on disk. Is that the right place to look?

**Answer:** Look at your Claude Agent SDK configuration instead, in two places. One is your hooks, the functions that intercept tool calls before execution and can block them. For instance, the TypeScript Hello World example has a `PreToolUse` hook that permits `.js` and `.ts` files only in `custom_scripts`. The other is `allowedTools`, the `query()` option listing the tool names the agent can use. Make sure it contains what the task needs:

```typescript
options: {
  allowedTools: ['Read', 'Write', 'Edit']
}
```